The homepage hostname and the redirect URIs of a Sign in with Claude app (beta) should be settled before the app is published from the Claude Console. A redirect URI is the address that the browser returns to after sign-in; register every one that you need, and treat the hostname as final. Editing them after publication can trigger a review and restrict who signs in. A redirect URI added at that stage must also be on a proven domain, although loopback addresses such as `localhost` are exempt.